When a plant has approved only one supplier for a commodity, the supplier skills in Claude for Manufacturing should be able to flag that fact instead of discovering it. For this reason the plugin's config profile, the plant setup file its skills read, marks such a commodity "single source". The mark goes in a table with three columns (Commodity, Approved, Notes) that is gathered in onboarding Step 8 and supplies the candidate list for `supplier-quote-request`. That table sits under the heading `### Approved suppliers`.